`prompts/01-dependency-map.md` is the Step 1 prompt in the Claude Code Migration Kit, published on GitHub as anthropics/code-migration-kit-with-claude-code. The kit supports large-scale language migrations with Claude Code. This prompt has no prerequisites and can start immediately. Its product is the dependency map, the file that orders all the migration work. The map's results feed two later artifacts: the work manifest and the package map in the migration rulebook.